A dynamic workflow in Claude Managed Agents (beta), the plan an agent wrote for a workflow run, is sometimes unobtainable. Examples include a session with no run yet, a run that is still open, an archived session, an agent that no longer has the text, and a printout whose phase names disagree with `workflow_run.created`. What remains is the run's events and threads. A change based on them should be described as an inference from that evidence, not as a reading of the workflow.